**Q: We just agreed to bring on our first employee in a country where we've never had anyone. I'm guessing that's the sort of moment the employment-legal plugin's kickoff skill was built for?**

Your guess is right. In the employment-legal plugin of Anthropic's claude-for-legal repository, the `expansion-kickoff` skill is meant for exactly that situation. Its description lists example phrases that call for it: "we're hiring in [country]", "expansion to [country]" and "first hire in [country]", where [country] stands for the place in question. A first hire abroad matches the third phrase almost word for word. The skill's purpose is to begin international expansion planning for that new country.